**`servers of another release are still running`: database state and retry**

`servers of another release are still running` is the log message for a migration that self-hosted Claude Managed Agents refused during an upgrade. The migration is the database schema change that runs before servers start, and a refused one leaves the database as it was. Go back to the "Stop running work" step, repeat the upgrade from there, and verify that all servers stop. A server that didn't shut down cleanly is treated as running for 20 seconds, so allow that time to pass in such a case.